**GSE110004: the complete GEO/SRA example**

GSE110004 is the yeast RNA-seq study that the GEO/SRA guide of the nextflow-development skill, in Anthropic's bio-research plugin, reanalyzes as its complete example. The work takes four steps: fetch study info, download interactively (choosing option [1], the paired-end RNA-Seq group), generate a samplesheet, and run nf-core/rnaseq with genome R64-1-1 and the docker profile.

```bash
python scripts/sra_geo_fetch.py info GSE110004
python scripts/sra_geo_fetch.py download GSE110004 -o ./fastq -i
python scripts/sra_geo_fetch.py samplesheet GSE110004 \
    --fastq-dir ./fastq \
    -o samplesheet.csv
nextflow run nf-core/rnaseq \
    --input samplesheet.csv \
    --outdir results \
    --genome R64-1-1 \
    -profile docker
```